Hannah, a technical writer, opens her terminal in the documentation subfolder of her company's repository and starts Claude Code there. The engineers committed team permissions and hooks at the top of the repository, but none of them seem active in her sessions, and she has considered copying the file into her subfolder.

No copy is needed. Claude Code reads the shared project settings file, `.claude/settings.json`, from the session's primary working directory. To use the one committed at the repository root, Hannah has to start Claude Code at the repository root.

The personal file, `.claude/settings.local.json`, behaves differently: in a git repository Claude Code normally uses it at the root even from a subdirectory, with exceptions such as Windows. Some committed settings also wait until Hannah trusts the folder.